Getting a tracking pixel installed meant asking an engineer, and getting a custom workflow built meant filing a ticket with support. Those two dependencies illustrate the kind of work that one non-technical marketer long took to be beyond him. The marketer is Austin Lau of Anthropic's Growth Marketing team, who held that assumption for most of his career, according to the article Anthropic published on January 26, 2026 about how he later built ad tools with Claude Code.